**Keeping work available when a Claude Team or Enterprise member leaves**

A member who knows colleagues will need to carry on with something in a private project has to open that project up, since removal from a Claude Team or Enterprise organization leaves private projects inaccessible to everyone else there. If the whole organization should continue the work, the member makes the project editable by everyone in it. If only certain colleagues should, the member invites them and gives them "Can edit" access. Both are done by adjusting the project's permissions.